**Q: The competitive-brief skill asks different interview questions for won and lost deals, correct?**

Correct. In Anthropic's product-management plugin, both of the skill's win/loss interview lists open with "What problem were you trying to solve?" and then diverge.

For wins:
- What alternatives did you evaluate? (This reveals the competitive set.)
- Why did you choose us over alternatives?
- What almost made you choose someone else?
- What would we need to lose for you to reconsider?

For losses:
- What did you end up choosing? Why?
- Where did our product fall short?
- What could we have done differently?
- Would you reconsider us in the future? Under what conditions?